When a business owner asks "am I going to run out" or complains that "we keep running out of filters," the request concerns reordering inventory. The same is true of "draft a PO for my supplier," "what do I need to reorder," "how much cash is sitting in the warehouse," and the single word "restock." In Anthropic's Small Business plugin, these phrases are the cue to use the skill called `restock`.